Before moving a season of wedding photos into Google Drive, a photographer called Jonas wants to confirm which account his token belongs to and check his storage allowance. He would also like to see which file formats the service can convert.

One request covers all of this. In the Google Drive API v3, `GET /about` returns the current user, the storage quota and the supported import and export formats. The google-drive-api skill's reference, in the google-drive plugin of the anthropics/claude-tag-plugins repository, suggests this `fields` value, which selects the parts of the response to return:

```
GET https://www.googleapis.com/drive/v3/about?fields=user,storageQuota,exportFormats,importFormats
Authorization: Bearer ${GOOGLE_ACCESS_TOKEN}
```

Here `user` tells Jonas which account is acting, `storageQuota` covers his storage, and `exportFormats` and `importFormats` list the supported formats. Naming the fields matters because the default field set is minimal.